**Once after PR creation** and **After every push** are per-repository settings of Code Review, Claude's managed GitHub review service. Under either one, a review starts when a pull request is opened or reopened, or when a draft is marked ready for review. **After every push** also starts a review on each push, as does subscribing a pull request by commenting `@claude review always`. If the pull request still adds and removes the same lines after a push, Code Review can keep the earlier result rather than review again.